**Claude Fable and Claude Mythos: where long turns can resume on AWS and Azure**

Two model families show how much cloud support for Resumable Messages varies. The feature is a Messages API beta that lets one assistant turn pause, return a resumption token, and finish in a later request.

*Claude Fable* is covered widely on AWS. Claude Fable 5.1 and Claude Fable 5 are supported by each of the three AWS options: Amazon Bedrock, Amazon Bedrock (bedrock-runtime) and Claude Platform on AWS. Claude Fable 5.2 has narrower coverage. It is offered on bedrock-runtime and on Claude Platform on AWS, while Claude Fable 5.1 is the newest Fable version that Amazon Bedrock lists.

*Claude Mythos* appears on AWS only through Bedrock, and the two Bedrock offerings are one version apart. Amazon Bedrock carries Claude Mythos 5.1 and Claude Mythos 5. The bedrock-runtime offering carries Claude Mythos 5.2 and Claude Mythos 5.1. That leaves Claude Mythos 5.1 as the one Mythos version common to both. Claude Platform on AWS names no Mythos model for this beta.

On Microsoft Foundry (hosted on Azure), neither family is present. The seven models listed there are Claude Opus 5.5, Claude Opus 5, Claude Opus 4.8, Claude Sonnet 5.6, Claude Sonnet 5.5, Claude Sonnet 5 and Claude Haiku 5.5.

Every Bedrock entry above comes with conditions. Neither Bedrock offering provides Resumable Messages in AWS GovCloud, and on bedrock-runtime the calls must go through InvokeModel, since Converse isn't supported.